**Q: `cache_creation_input_tokens` is nonzero on every turn of my Claude conversation. Shouldn't it fall to 0 once caching kicks in?**

In a multi-turn conversation it shouldn't. When each Messages API request marks the final block of the final message with `cache_control`, every turn brings new content to cache. A correctly configured setup reports these values in the usage of each response:

- `cache_read_input_tokens` holds the tokens in the conversation up to the previous turn.
- `cache_creation_input_tokens` holds the tokens in the new assistant and user turns.
- `input_tokens` holds the tokens in the new user message, and this number is minimal.

Writes on each turn are therefore expected, sized to the latest exchange, while reads cover the earlier history. To see the fields in the Python SDK, print the usage object:

```python
print(response.usage.model_dump_json())
```